A data engineer supports the seller assistant at an online marketplace. Some seller questions need long digging through documents and data with many false starts, and he wants that exploration kept out of the main conversation.

Anthropic's September 2, 2026 guide to commerce agents generally prefers a single agent with skills, yet it says subagents earn their place in a case like this. The condition is that the orchestrator, the main agent, can call the subagent as a tool for a narrow or self-contained task that would benefit from its own dedicated context window.

The guide's common production example is a deep-research subagent. It searches and reads documents, writes and runs code, traverses data models and hits dead ends. All of that work happens inside one or more subagents, and only a compact answer comes back to the orchestrator.